A `ValueError` raised while creating a Bedrock client, after upgrading the `anthropic` Python SDK from 0.x to 1.x, is what a missing AWS region produces. Such code ran on 0.x because the SDK warned and then used `us-east-1`. That fallback is gone in 1.x, and the failure arrives when the client object is constructed. Both the synchronous `AnthropicBedrock()` and the asynchronous `AsyncAnthropicBedrock()` behave this way.